To let Claude work with GitHub, AWS, or a database, something has to stand between the developer's application and that outside service. A wrapper that already contains ready-made tools for Claude fills this role and makes the calls to the service itself. In the Model Context Protocol (MCP), that wrapper is called an MCP Server, and each one fronts an outside service in this way.